# Walkthrough: building a Java catch ladder for streamed Claude replies

This handler wraps a streaming Messages API request made with the Anthropic Java SDK. A class also catches its subclasses, so each rung is narrower than the ones below it. `streamChapter()` stands for the application's own call.

```java
try {
    streamChapter();
} catch (com.anthropic.models.EnforcedSpendLimitReachedException e) {
    pauseQueue();
} catch (RateLimitException e) {
    requeueWithLimit();
} catch (SseException e) {
    discardPartialText();
} catch (AnthropicServiceException e) {
    report(e);
}
```

**Rung one: the spend cap.** The Messages API marks the monthly spend-cap 429 with an error code, a value that names one specific cause, and the SDK gives that code a class. The class lives in `com.anthropic.models`, outside the `com.anthropic.errors` package that holds the other three. PHP and Ruby place theirs apart too, as `Anthropic\EnforcedSpendLimitReachedException` and `Anthropic::EnforcedSpendLimitReachedError`.

**Rung two: other 429s.** `RateLimitException` is the parent of the spend-cap class and catches it as well, which is why it comes second. The ordering also applies to `RateLimitException` in PHP and `RateLimitError` in Ruby.

**Rung three: error events.** The API can send an error as an event once a stream is open. `SseException` catches those events and nothing else. Other SDKs expose them through `APIStatusException` (PHP), `APIStatusError` (Ruby), `StreamError::Event(error)` (Rust) and `errors.As(stream.Err(), &apierr)` (Go, with `apierr` declared as `*anthropic.Error`).

**Rung four: the remaining API errors.** `AnthropicServiceException` spans all error responses and all stream error events. With the third rung in place, it receives the responses that no earlier rung claimed. Removing the third rung sends stream events here.